**Ownership transfer of an MCP SEP**

Ownership transfer lets a Model Context Protocol (MCP) Specification Enhancement Proposal (SEP) pass to a new author. It is possible when the original author no longer has time for the SEP or cannot be reached. The original author stays on as co-author if they wish. Disagreement with the author's direction is not grounds for transfer, and a contributor in that position writes a competing SEP instead.